External knowledge restriction narrows what Claude may draw on. The developer writes an explicit instruction to use only information from the provided documents and to leave general knowledge aside. It is one of the four advanced techniques for minimizing hallucinations, meaning output that is factually incorrect or inconsistent with the given context. Like the others, it reduces such output rather than eliminating it, so critical information should always be validated.